Three storefront turns and five portal turns make up the sample conversations in the travel README of Anthropic's anthropics/commerce-agents repository. In the portal sequence a rate change is staged and must be approved on its card, and turns four and five come after that approval. A script runs each sequence: `scripts/smoke_chat.py --vertical travel` for the storefront and `scripts/smoke_chat.py --vertical travel --merchant` for the portal.